Short-term API keys for Claude Platform on AWS are time-limited tokens generated from AWS credentials, and the Anthropic SDK does not refresh them automatically. Renewal is your code's responsibility and has two steps. When a token expires, generate a new one, then construct a new client (the beta `AnthropicAWS` in Python) with it. A token lasts 12 hours at most.